**Moving a leftover Legacy workspace or channel to Claude Tag**

Pairing a Slack workspace with a Claude organization defaults every workspace and channel to the New version, Claude Tag, but some may remain on the earlier Claude in Slack. Those show **legacy Claude in Slack** in the **Changes from defaults** column under **Claude's access > Channels** (`claude.ai/admin-settings/claude-tag?access=channels`). To fix one, an admin opens its page, selects the **Advanced** tab, and picks **New** for **Claude Tag version**. The **Slack** row never shows that marker, so its page needs a separate check. Team plan organizations that have only the **Respond in channels** switch lack these controls.